`content` holds a string on the tool turns of a `/claude-api build-eval` trace file (`traces/<id>_rep<k>.json`, a JSON list of turns for one case). On a `tool_call` entry the string is the pretty-printed arguments, and on a `tool_result` entry it is the tool's output. Neither is a nested JSON object, so the inner quotes are escaped. The call, the result and the final answer are separate entries:

```json
[
  {"role": "tool_call", "name": "get_quote",
   "content": "{\n  \"symbol\": \"AAPL\"\n}",
   "thinking": "Need the current price."},
  {"role": "tool_result", "content": "{\"price\": 187.42}"},
  {"role": "assistant", "content": "AAPL is trading at $187.42."}
]
```